On the eval report for a car-rental desk assistant, the third prompt version carries a WARNING badge. A new teammate assumes the badge means that the version was thrown out, and is puzzled to find its scores still plotted in the chart beside the others.

In Claude Platform's hillclimb report, the badge is a notice and nothing more. Each version under comparison is a variant, and a variant's `suspicious.note` in the hillclimb state schema (v2) surfaces as the WARNING badge. Hovering over the badge reveals the text of the note, which is where the teammate learns why the version was flagged.

The flag does not exclude the variant from tables or charts. Its scores remain visible next to the baseline and the other variants, so anyone comparing them should read the note first and then judge how much weight those results deserve.